"Common workflow patterns for AI agents—and when to use them" is a Claude Platform article that Anthropic published on March 5, 2026. It offers practical guidance on how to structure agent tasks using three common workflow patterns, and it lays out the tradeoffs and benefits that come with each one. The three patterns it covers are sequential, parallel, and evaluator-optimizer.